To archive the chat messages from a recorded Zoom meeting, look for the text file with a .txt extension, which has the file type CHAT. Meeting timeline events are stored separately, in a .json file whose type is TIMELINE. These meanings are given by the file types table for Zoom cloud recordings in the Zoom plugin's Recording & Transcription guide, found in anthropics/knowledge-work-plugins.